**How to move work from the Claude Science desktop app into Claude**

Claude Science, Anthropic's product for scientific analysis, is not going away. It is moving from the standalone desktop app into Claude. Access to the standalone app ends December 16, or January 8 for Enterprise. Your projects will not be deleted, but they will not move unless you take action.

1. Check that you can use Claude Science in Claude. It is in beta on the Pro, Max, Ultra, Team and Enterprise plans. Team and Enterprise users need their admin to enable it first, and the admin may also need to set up the move.
2. Go to the computer or server that you used to access the desktop app, because your previous work is still stored there.
3. From that same device, visit claude.ai/move-claude-science.
4. Follow the steps to select which work from the app you want to add to Claude.

Adding work uploads a copy to your Claude account, and the originals stay where they are. Since the work lives on your own computer or server, you can add it to Claude even after access to the app ends.

Chats and files in Claude Science are stored under the same data policies as the rest of your Claude account, because Claude Science runs in Claude. On Team and Enterprise plans, Anthropic by default does not use your inputs or outputs to train its models. On Free, Pro, Max and Ultra plans, you can view your settings at Settings > Privacy.